**Q: I maintain an MCP server. Do I need to change any code because of SEP-994? And where can I read the guidelines it produced?**

No code changes are needed. SEP-994, created on 2025-07-17, is a Process-type proposal for the Model Context Protocol (MCP) community. It establishes new processes for how contributors communicate and record decisions, and it does not affect existing protocol functionality, so your server's behavior is untouched by it.

The communication guidelines that implement the proposal are published at https://modelcontextprotocol.io/community/communication. They become relevant when you take part in the MCP project as a contributor and need to choose the right channel.